**Claude Sonnet 5 pricing**

Claude Sonnet 5 has a standard price of $2 / $10 USD per MTok (million tokens). These figures began as introductory pricing and were made the standard price on August 10, 2026. An increase to $3 / $15 USD per MTok had previously been scheduled for September 1, 2026, but Anthropic cancelled it.